A platform engineer runs Claude Code, Anthropic's agentic coding tool for the terminal, on build machines where scratch files have to go in a particular folder. She also wants every task on those machines to stay in the foreground.

Two environment variables from consecutive releases cover these needs. Claude Code 2.1.5 added `CLAUDE_CODE_TMPDIR`, which overrides the temp directory used for internal temp files. The changelog describes it as useful for environments with custom temp directory requirements. One release earlier, Claude Code 2.1.4 added `CLAUDE_CODE_DISABLE_BACKGROUND_TASKS`, which disables all background task functionality. That includes auto-backgrounding and the Ctrl+B shortcut, so the variable removes both the automatic route and the manual keystroke. She uses `CLAUDE_CODE_TMPDIR` for the folder and `CLAUDE_CODE_DISABLE_BACKGROUND_TASKS` to keep work in the foreground.